Artists on a greeting-card marketplace upload about a thousand designs a week, and the owner wants a dollar figure before letting Claude tag them. The estimate is the images' visual tokens (28×28-pixel patches) multiplied by the model's input-token price.

A 1000x1000 px design uses 1,296 visual tokens, so 1,000 designs use 1,296,000. At $1 USD per million input tokens, Claude Haiku 4.5 (standard resolution tier) costs about $1.30 USD for the batch. At $4 USD per million, Claude Opus 5.6 (high-resolution tier) costs about $5.18 USD for the same images.

Image size affects the bill too. If artists upload 3840x2160 px originals, Claude Opus 5.6 uses 4,784 tokens for each after downscaling, and 1,000 of them cost about $19.14 USD. These figures cover the image input, and per-token prices for other models are at claude.com/pricing.